**Which field confirms what was deleted?**

Every night, Rafael's Ruby job removes old message batches and unused skills, then records what went away by reading `id` from each delete response. A teammate reviewing the code flags that field as deprecated.

The teammate is right. The Anthropic Ruby SDK moved delete responses to resource-named ID fields, whose names state the kind of resource, across three releases:

- 2.21.0 (2026-12-14) added `skill_id`, `message_batch_id`, `telemetry_destination_id` and similar fields and deprecated `id`.
- 2.23.0 (2026-12-18) did the same for Claude Tag delete responses.
- 2.24.0 (2026-12-21) extended it to more delete responses.

Rafael's job should read `message_batch_id` after deleting a batch and `skill_id` after deleting a skill. For telemetry destinations the change went further: as of 2.22.0 (2026-12-16), the API's delete response has `telemetry_destination_id` instead of `id`.